# Troubleshooting: a Claude Code self-hosted session loses its slot in the middle of a turn

**Applies to:** the runner in Claude Code self-hosted environments (public beta on Team and Enterprise plans). The runner is the process that executes cloud sessions on your own hosts, and it runs a Claude child process for each session.

**Symptom.** A session was working through a turn such as `/code-review`, and the runner released its slot before the turn ended.

**Likely cause.** Check the installed version first. From v2.1.299 through v2.1.308, the runner released a session once the startup timeout passed without a `user` or `assistant` message, even when a turn was in progress.

**Fix.** Update both the runner and the child binary to v2.1.309 or later.

**What the timeout does after the update.** `--startup-timeout-min <n>` defaults to `15`, and `0` turns it off. The runner gives up a session's slot when the child hasn't initialized within `<n>` minutes after cloning. If a turn begins before initialization, the session holds its slot until `<n>` minutes go by with no line on the child's activity channel.

**If the release happened after initialization.** The startup count is cleared as soon as the child initializes, so look at `--release-idle-session-min`, which governs release from then on.

**The opposite problem.** When a child is alive but stuck, set `--kill-session-after-min` to put a limit on the session.

**A unit mistake to rule out.** The paired variable `SELF_HOSTED_RUNNER_STARTUP_TIMEOUT_MS` is in milliseconds, so a value of `"15"` means 15 milliseconds and not the 15-minute default.